**Q: There seem to be several dated code execution classes in the Anthropic C# package. For programmatic tool calling, which date do I pick?**

Pick `CodeExecutionTool20260120`. In the Claude API C# SDK, the key types for programmatic tool calling are `CodeExecutionTool20260120`, `ToolResultBlockParam` and `ContentBlockParam`. The class that is easiest to confuse it with is `CodeExecutionTool20260521`, which is the key code execution type for Agent Skills, where it is used together with `ContainerParams` and `SkillParams`.

Programmatic tool calling is non-beta. Send the request through `client.Messages.*` and build it with the `MessageCreateParams` from `Anthropic.Models.Messages`, not the class of the same name in `Anthropic.Models.Beta.Messages`.